**Ten retries in the async sample: is that the SDK default now?**

*I noticed that the client in Anthropic's example Python loop for async tools (Claude Messages API) retries 10 times. Did the default change?*

No, the SDK's default is 2 retries for a failed request. The example raises it to 10 on purpose, so that a short API overload doesn't end the loop while an async call is running.

The stakes are higher here than in an ordinary loop, because when this loop stops, its `finally` block stops the running work. Ten retries usually take under a minute, or longer if the API says how long to wait. If the last one fails too, or the SDK doesn't retry that error, the loop still ends.